**After I added a request hook, my self-hosted Agent Proxy won't start at all. I ran `chmod 777` on the hooks folder to rule out permissions. Any ideas?**

That `chmod 777` is itself a reason for the refusal. The self-hosted Agent Proxy checks the request hook, the executable named `request`, and its location, and it refuses to start in these cases:

- `request` isn't a regular file with an execute bit.
- The hooks folder, `request`, or any directory above them is group-writable or world-writable.
- The folder, `request`, or any directory above them is owned by anyone other than root or the proxy's account.

Check every parent directory, not only the folder that `SELF_HOSTED_AGENT_PROXY_HOOKS_DIR` names. On a VM, mode 755 with `root:root` is the setup to use for both folder and file.